**Q: My long-running host starts many srt sessions on Windows. I believe the network block check is remembered within the process once it passes. True?**

True, with two exceptions. In Anthropic Sandbox Runtime (srt) on Windows (alpha), `initialize()` verifies the egress fence, the WFP filters that block connections made as the sandbox account. It runs the probe under the write-restricted token that sandboxed commands get, and it fails if the probe is not blocked.

A passed check is remembered for the rest of the process until one of two things happens: the sandbox account changes, as it does with a re-install, or a session asks for the other loopback mode through `network.allowLocalBinding`.